**Thinking context: what is kept and what it occupies**

Thinking context in the Claude API comes down to two rules about thinking, the feature through which Claude reasons before answering. First, thinking counts against the context window. Second, the model determines which thinking blocks from earlier turns stay in the context, so retention has to be checked for each model in use. A retained block counts as input at the length of the full thinking, and its summary's length is not the measure. Blocks that the API strips or drops go unbilled. Thinking block clearing removes earlier blocks, but Claude loses that reasoning and the cache misses from the first cleared block.